For quick jobs such as tidying a folder or assembling a short report, the plan Anthropic points to for Claude Cowork is Pro. Paying monthly costs $20, while an annual subscription is charged as $200 up front and listed at $17 per month. These prices exclude applicable tax, are subject to usage limits, and may change. One caution accompanies the Pro listing: Cowork, where Claude carries out multi-step work in chosen files and tools, uses up limits more quickly than Chat does, so anyone with heavy usage is advised to consider an upgrade.